Three ideas sit on the whiteboard of a ferry-timetable chatbot team: run Claude in Europe, split traffic between locations to double capacity, and move stored data somewhere else next year. Claude Platform's data residency controls currently rule out all three.

Inference geo, meaning where the model runs for a request, offers only `"us"` and `"global"`, so no European value exists. The nearest option is `"global"`, which may run inference in any available geography. Splitting traffic adds no capacity, because rate limits are shared across all geos. Workspace geo, meaning where data is stored at rest and where endpoint processing such as code execution happens, offers only `"us"` and can't be changed after the workspace is created.

The choice left to the team is `"us"` or `"global"` in the `inference_geo` parameter, which Claude 4.6 and later models support.